An engineering manager asks a new hire how big the full evaluation will be before signing off on it. The hire has only two small trial runs to go on.

In the support-desk example of the GitHub repository anthropics/single-agent-loop-kit, those two runs (tasks `t08` and `t09`, under the variant `probe`) feed an estimate script:

```bash
python3 ../../skill/scripts/estimate.py .claude/hillclimb/support-desk probe --tasks 19 --reps 2 --heavy 3
```

It prints a token range for the full baseline, which is the eval run on the unchanged app. It also prints a likely figure that assumes three of the nineteen tasks are as heavy as `t09`, as the three that read a device log are. The hire should present the number as rough, since it is rough on purpose. After the baseline has run, estimates come from the baseline itself and are much closer.